**Q: I've been told that upgrading to a stronger Claude model is a quality move and never a speed move. True?**

That's too absolute. A more capable Claude model sometimes finishes a task in fewer turns, and a task with fewer turns can end sooner even if each call is slower. So a latency shortlist should draw from the current lineup above your model as well as below it. Two cautions apply. The gain happens only sometimes, so confirm it on your eval in seconds per completed task. The larger model also costs money: work out what it adds per task and count that amount against your cost limit before you adopt it.